**Matching a need to a part of a Cowork project**

To make Claude follow a tone, format, or rule across all of a project's tasks in Claude Cowork, write it into the project's instructions. For work that should recur, set up scheduled tasks, which belong to that project. To give Claude reference material, add a local folder, link a chat project, or paste a URL as context. What Claude retains from your work in the project is its memory. Each project holds its own version of all four.